A QA team wants Claude to click through its booking software in place of brittle test scripts. Part of the product is a desktop program and part is a website, and the lead developer asks where the captured screens and pages end up.

The Claude Messages API has two client-side tools for this. The computer use tool (`computer` toolset or tool) captures and stores screenshots and files in your environment, not at Anthropic. It is eligible for both zero data retention (ZDR, Legacy and Enterprise Frontier Safeguards) and HIPAA readiness.

With the browser use tool (`browser` toolset), Anthropic does not run browser actions or retain page content beyond standard API handling. It is ZDR eligible but not covered under HIPAA readiness. Requests that include it are not blocked, so a successful call is no proof of coverage. The two tools match on ZDR and differ on HIPAA.